# Code review: a release script for the Claude Plugins API

The script under review publishes a new version of a Plugin owned by a Claude Enterprise organization, using the Create Plugin Version endpoint.

```bash
curl https://api.anthropic.com/v1/organizations/plugins/$PLUGIN_ID/versions \
    -H 'Content-Type: multipart/form-data' \
    -H "Authorization: Bearer $ANTHROPIC_API_KEY" \
    -F 'files[]=@plugin.zip'
echo "New version is live for all members"
```

**Header missing.** The request sends neither `anthropic-beta: ce-plugins-2026-09-01` nor `anthropic-version`. Leaving out the beta header is fine, because it is accepted but not required, but a request without it must send `anthropic-version`.

**Archive upload: approved.** The `multipart/form-data` body, the same as for creating a Plugin, can carry a single `.zip` or `.plugin` archive holding all the files. The other option is one part per file, with each part's filename set to the file's path within the Plugin, such as `skills/review-pr/SKILL.md`.

**Suggestion: add release notes.** The optional `release_notes` field takes up to 5,000 characters, is stored with the version, and appears in its version history in claude.ai. As written, the response would show `release_notes` as null.

**The final message overclaims.** A new version becomes the one served to members unless the Plugin's served version has been pinned. The response contains the stored version and does not settle which version is served; the script has to read the Plugin back before announcing anything.

Revised request:

```bash
curl https://api.anthropic.com/v1/organizations/plugins/$PLUGIN_ID/versions \
    -H 'Content-Type: multipart/form-data' \
    -H 'anthropic-version: 2026-10-21' \
    -H "Authorization: Bearer $ANTHROPIC_API_KEY" \
    -F 'files[]=@plugin.zip' \
    -F 'release_notes=Adds a review checklist for database migrations.'
```